Building a PDF batch for Claude in Python goes from the inside out. Write a user message with the document and the question, place it in `messages` next to the model and token limit, and wrap those settings as `params` beside an identifying `custom_id`. With `pdf_data` as the base64 string:

```python
messages = [{"role": "user", "content": [
    {"type": "document", "source": {
        "type": "base64", "media_type": "application/pdf", "data": pdf_data}},
    {"type": "text", "text": "What are the key findings in this document?"},
]}]

client = anthropic.Anthropic()
message_batch = client.messages.batches.create(requests=[
    {"custom_id": "my-first-request",
     "params": {"model": "claude-opus-5-6", "max_tokens": 1024, "messages": messages}},
])
```

The outermost layer is the Message Batches API method, `client.messages.batches.create`.